A startup's operations lead begins setting up contract review from inside a project folder on her laptop. The signed vendor agreements she plans to share are sitting in Downloads and Dropbox.

The cold-start-interview skill of the commercial-legal plugin, in Anthropic's claude-for-legal repository, checks for this before its orientation. If the working directory is inside a project rather than the user's home directory, the skill tells Claude to warn once that the plugin may be project-scoped, meaning it can read only files in that directory. Reading documents from Downloads, Documents or Dropbox calls for a user-scoped install, which QUICKSTART.md covers.

Claude is then to ask her to confirm before proceeding. She can continue with project scope and move the files into that folder, or pause to reinstall user-scoped. When the working directory is the home directory, the check is skipped silently.